Claude Cowork runs on three kinds of platform: web, desktop, and mobile. Cowork is the Anthropic product in which a person collaborates with Claude on shared workspaces and long-running tasks, and it is not limited to a single one of those platforms. A person can use it on the web, on desktop, or on mobile.